Spotting workload imbalances, analyzing trends in productivity and bringing operational insights to the surface are tasks that a Claude marketplace listing assigns to the Hubstaff MCP server. The same Hubstaff listing adds a fourth use, saying that users can "interact with Hubstaff data through natural language and agent workflows." All four uses are claims made by the listing.